**What does `via_entitlement_leg` mean?**

*Q: Odd field name. I see `via_entitlement_leg: true` on an agent proxy credential event from the Compliance API. Does that mean an Owner did it?*

No, it points the other way. In the `authorization_basis` object of a `ccr_agent_proxy_credential_created` activity (from `GET /v1/compliance/activities`), which explains how the actor was authorized to create a Claude Code agent proxy credential, `via_entitlement_leg` is true when the permission came from a custom role assigned in Roles & permissions. It is false when the permission came from a built-in Owner or Admin role.

One caution when you read false: the field is also false when `via_account_assignment` is true, meaning the actor was directly assigned as a manager of the Slack channel rather than authorized through a role.